A bike-share operator's Rust server accepts incoming HTTP notifications about its repair-scheduling agent. Anyone who finds the URL could post a fake one, so the developer has started writing his own signature check after parsing the JSON.

These notifications are Claude Managed Agents webhooks (beta), and the Rust SDK already has the check:

```rust
let event = client.beta().webhooks().verify(&body, &headers)?;
```

One call checks the delivery's signature and its timestamp, then returns the parsed event. His hand-written check and separate parsing step can both go.

The `body` argument must be the raw request body. His handler should capture the body as it arrived and pass that, not a version that was parsed and serialized again. The `headers` argument holds the request's headers. A client created with `Client::from_env()` takes the signing secret from the `ANTHROPIC_WEBHOOK_SIGNING_KEY` environment variable.